Trust in a diff comes from knowing what is in the code right now and why each edit helps. For a Claude-powered app tuned against an eval, a description as vague as "reworded the system prompt" leaves the second question open, so it falls short. The user is asked to merge on the strength of the report, which therefore lists every change still applied with a specific one-sentence reason. In `/claude-api hillclimb`, that sentence is taken from the change's `change.md`.